**Question:** Our fleet runs a mix of old and new Claude Desktop on third-party (3P) builds. Can I push `codeSessionRetentionIncludeSshAndWsl` now and let the old ones just ignore it?

**Answer:** Don't count on old builds ignoring it harmlessly. The key, which extends `codeSessionRetentionDays` to Code sessions on SSH hosts and in WSL, needs Claude Desktop 18.19841.0 or later. A version that doesn't recognize it can turn off other settings. On Linux devices there's an extra risk: such a version can leave automatic deletion of idle sessions switched off. The safe order is to update every device to 18.19841.0 or later first, and only then add `codeSessionRetentionIncludeSshAndWsl` to the configuration.